The three-part delegation pattern for Claude Fable 5.1 coding agents keeps the lead agent working while subagents run:

1. The tool that starts a subagent returns immediately.
2. Each subagent's result goes back to the lead in a later `user` message once it is ready.
3. The lead has a separate tool it can call to wait for a result.

On coding tasks this lowers average time to completion at similar quality, token usage, and cost, although the model still often waits.